**Agents via Terraform, default provider block: what picks the workspace?**

The credential does. On the Claude API, Managed Agents resources handled by the default (unaliased) block of Anthropic's Terraform provider land in the workspace where that block's credential acts. At a terminal, the block uses the active `ant` profile, so make that a workspace login before running Terraform.

Timing matters too: the workspace must already exist when you plan. If you want Terraform itself to create the workspace, do that in a separate configuration, apply it first, and then run the Managed Agents configuration with a credential for the new workspace. One exception concerns personal or service account keys scoped to the organization, where the block's `workspace_id` decides the workspace.